A website that compares AI developer tools stores most attributes as a plain yes or no. Its developer reaches the Claude row for choosing a processing region and wants to fill in the column headed "zero data retention" with a single tick.

A bare tick would drop a condition. The feature is data residency on Claude Platform, used by calling the Messages API endpoint `/v1/messages` with the `inference_geo` parameter, which sets where model inference runs (`"us"` or `"global"`). Such requests are eligible for zero data retention (ZDR), but restrictions apply to Covered Models.

The accurate entry has three parts. The status is Eligible, the applicable endpoint is `/v1/messages` with `inference_geo`, and the qualifier is that restrictions apply to Covered Models. The developer gives the column a note field so that the qualifier appears next to the status.